**Q: After the YAML header in my SKILL.md, is there a required template with set headings for Agent Skills instructions?**

There isn't one. The Markdown body that follows the frontmatter holds the skill's instructions, and the Agent Skills format puts no format restrictions on it. Write whatever helps agents perform the task effectively.

If you want a starting structure, three sections are recommended:

- Step-by-step instructions
- Examples of inputs and outputs
- Common edge cases

For a PDF skill, that could mean the steps for filling a form, a sample input with its expected output, and notes on unusual cases. These sections are suggestions and not requirements, so you can name, order or omit them as the task demands. The strict field rules apply to the frontmatter.